Hiro, a product manager, wants to see everything Claude has saved about him before tidying up old project details. He also uses Claude Duet and assumes its notes will be on the same screen.

In Claude's new memory experience (indicated by Settings > Memory or a "Generate memory from chats" setting), saved memory is viewed by going to Settings > Your Claude and selecting "Open" next to Claude's memory. In the older Settings layout, the path is Settings > Memory.

His assumption about Claude Duet is wrong, though. This memory view doesn't include Claude Duet's working notes, so he won't find them there. To remove those notes, Hiro has to delete his Claude Duet data.